**`NOT_FOUND` and "User not found"**

The code `NOT_FOUND`, stored under `extensions.code`, accompanies the message "User not found" in an example of a failed user lookup. The same error object gives `locations` as line 2, column 3, and `path` as `["user"]`, while the top-level `data` field is `null`. This is how the partner-built Zoom plugin (anthropics/knowledge-work-plugins) illustrates, in its GraphQL reference, an error body from the beta Zoom GraphQL API.

```json
{
  "data": null,
  "errors": [
    {
      "message": "User not found",
      "locations": [{ "line": 2, "column": 3 }],
      "path": ["user"],
      "extensions": {
        "code": "NOT_FOUND"
      }
    }
  ]
}
```